**What files come out of a market sizing task in Claude Cowork?**

*I assumed I'd just get one long report that I'd have to split into slides and a spreadsheet myself. Is that right?*

No. Asked for a deck, a workbook and a source document, Claude Cowork researches the market, applies the TAM/SAM/SOM framework (total addressable, serviceable addressable and serviceable obtainable market) and generates three coordinated deliverables. For a request about enterprise project management software in North America, they could be:

- `Enterprise_PM_Market_Sizing.pptx`, a presentation with the TAM, SAM and SOM results
- `PM_Market_Calculations.xlsx`, a workbook holding all calculations and their methodology
- `Market_Sizing_Sources.md`, a Markdown file citing all data points

The presentation carries the results, and the other two files show how they were calculated and where the data came from.